**What `/compact` costs in Claude Code**

`/compact` produces its summary through a separate request that repeats the system prompt, the tools and the history being summarized, then ends with a summarization instruction. While the prompt cache is warm, that request reads the prefix from the cache. A mid-session `/compact` therefore costs a fraction of what the context size suggests, and most of its time goes to generating the summary. After a break longer than the cache lifetime, the history is reprocessed as uncached input, which makes `/compact` most expensive when resuming an old session.